**Home-made timers around every call**

A recruiting platform's backend wraps each Claude call in timing code and prints the results to a log. The rest of the system already reports to an observability platform, and the log says nothing about tool uses that the Claude API runs itself.

OpenTelemetry support on Claude Platform traces Messages API requests, tool uses, and Managed Agents sessions with spans from two origins. With SDK tracing, the Anthropic SDK emits spans in your application, covering each request it sends and each tool that its tool runner runs. With API tracing, the Claude API sends spans to your observability platform for each model request and tool use that it runs. SDK tracing replaces the hand-written timers on the application side, and API tracing covers the work that happens on the API side.